After disabling the reasoning step in a spreadsheet-formula assistant, its developer expected a big drop in wait time. The drop was small, and the replies on screen became longer, walking through the logic before giving the formula.

This is a known effect of turning thinking off on the Claude API. The setting, available on models that accept it, removes thinking tokens, but some Claude models then move their reasoning into the visible reply. Those words are output tokens, and writing them takes time, so part of the expected gain can be given back. Since it depends on the model, it has to be measured for the one in use.

The developer should run the eval with thinking on and with thinking off, recording output tokens alongside seconds per task and answer quality. Looking only at the vanished thinking tokens overstates the gain.